**How to page through every member with `GET /v1/organizations/users`**

The Claude API's beta List Users endpoint returns members one page at a time. It uses cursor pagination, which means that each request names an object ID and receives the page adjacent to that object.

1. Choose a page size. The `limit` query parameter accepts values from 1 to 1000. Leaving it out yields 20 users per page.

2. Send the first request without a cursor:

```bash
curl "https://api.anthropic.com/v1/organizations/users?limit=100" \
    -H 'anthropic-version: 2026-10-21' \
    -H "Authorization: Bearer $ANTHROPIC_API_KEY"
```

3. Read `has_more` in the response. This boolean says whether more results remain in the direction you requested. When it is `false`, the walk is finished.

4. When it is `true`, take `last_id`, the ID of the final entry in `data`, and send it as `after_id`. The endpoint then returns the page that comes immediately after that object. If `last_id` was `user_01WxYzAbCdEfGhJkMnPqRsTu`, the next call is:

```bash
curl "https://api.anthropic.com/v1/organizations/users?limit=100&after_id=user_01WxYzAbCdEfGhJkMnPqRsTu" \
    -H 'anthropic-version: 2026-10-21' \
    -H "Authorization: Bearer $ANTHROPIC_API_KEY"
```

5. Repeat steps 3 and 4, collecting the `BetaOrganizationUser` objects from each `data` array.

Moving backward mirrors this procedure. The response's `first_id` is the ID of the opening entry in `data`, and passing it as `before_id` fetches the page immediately before that object. Both `first_id` and `last_id` are typed as string or null, so check for null before placing either one in a URL.